Starting, changing, archiving or deleting a session on Claude Models on Google Cloud (Anthropic managed) takes the Claude User or Claude Admin role (`roles/claude.user`, `roles/claude.admin`). The matching IAM permissions are `sessions.create`, `sessions.update`, `sessions.archive` and `sessions.delete`. A caller with only Claude Viewer (`roles/claude.viewer`) gets an HTTP 403 error from `POST /v1/sessions` or `DELETE /v1/sessions/{session_id}`, yet can call `GET /v1/sessions` and read sessions, because all three roles hold `sessions.list` and `sessions.get`.